**Normalizing Claude's pixel coordinates in Python**

Normalization converts the pixel positions Claude returns into fractions of the image size, and the divisor must be the resized dimensions. Those are the image's dimensions after Claude shrinks it and before Claude pads the bottom and right edges to a multiple of 28 px. The padded dimensions are never the right divisor, because they scale every coordinate slightly. The same rule holds when rescaling to the original image. For a 1075×1520 scan on a standard-tier model:

```python
resized_w, resized_h = 924, 1307  # not the padded 924x1316
x, y = 462, 700                   # a point Claude returned
norm_x, norm_y = x / resized_w, y / resized_h
```